**Glossary for Anthropic's elapsed-time results on Claude Opus 5.5**

**The changes.** A sentence telling the agent that time matters, plus a clock such as `[elapsed 252s]` added before each request.

**Configuration.** One of five setups on the Claude API: a single agent at `medium` effort (Claude Opus 5.5's default), a single agent at `low`, the `medium` single agent with the changes, and a `medium` team without and with them. Common to all were default adaptive thinking, production safety classifiers, streaming, and `max_tokens` at 128,000.

**Time.** Wall-clock duration of an attempt, beginning with its first request and ending when the last request by any agent finishes. Tool runs count.

**Typical task.** The median across tasks of each task's ratio between two configurations. Ratios replace minutes because the evaluation harness's tools determined part of the time, and yours will be faster or slower.

**Cost.** Model tokens alone, at Claude Opus 5.5 list prices. Billing assumes a cache breakpoint at the end of every request and the 5-minute lifetime: a request reads the previous prompt from the cache and writes what remains. The full prompt is written on an attempt's first request and on any request starting more than 5 minutes after its predecessor.

**Stopped attempt.** One halted by a production safety classifier and scored 0. Each configuration had three on DRACO (a deep-research benchmark), all on a single task, and 3% to 4% of attempts on HLE (Humanity's Last Exam). No finding changes when they are left out.

**Internal safety check.** A separate, Anthropic-internal check on each agent's tool use, absent from customer requests, that lengthened every request. On DRACO, without the changes, the single agent sent about twice as many requests and the team about a third more, so the time savings there probably appear slightly larger than they are.